A sales operations manager, Ravi, wants his reps to use some of what Claude can do in Jira freely, confirm other actions first, and never see the rest. He assumes that the only choice is turning Jira fully on or off.

Custom roles on the Claude Enterprise plan offer finer control. A connector is an app connected to the organization, and it exposes individual tools. On the Connectors tab of the role editor, under Organization settings > Roles, you set all connectors, each connector, or each tool to one of three levels: "Always allow," "Always ask," or "Blocked." A connector can also be set to Custom, which lets you set each of its tools individually.

For the reps' role, Jira is set to Custom and each tool gets its own level. This affects only members whose role is set to "Custom," within the organization-wide tool policy.